To pull token and spend figures for only the new unified Claude experience from the Cost and Usage API, an Enterprise organization filters with `products[]` and the value `chat_cowork_unified`. Filtering on `chat` or `cowork` remains valid but returns a different slice: usage by members who lacked access to the unified experience when they did the work. In admin settings and dashboards, the same experience is labeled Chat and Cowork unified.